# Worked example: Claude Code in an existing dev container, with two hiccups

Priya's repository already has a `.devcontainer/devcontainer.json` describing the team's dev container, an isolated Docker environment. She wants Claude Code in it and signs in with Anthropic as her provider.

A repository starting from nothing would save this complete file, replacing the `image` value with the project's own base image:

```json
{
  "image": "mcr.microsoft.com/devcontainers/base:ubuntu",
  "features": {
    "ghcr.io/anthropics/devcontainer-features/claude-code:1.0": {}
  }
}
```

Priya's file uses a Dockerfile, so she leaves out the `image` line and adds only the `features` block, which pulls in the Claude Code Dev Container Feature. She runs **Dev Containers: Rebuild Container** from the VS Code Command Palette.

The build halts with `Failed to install Node.js and npm`. Her base image ships without Node.js, the Claude Code feature tried to supply it as it does in that situation, and the install failed. She lists the Node feature first and rebuilds:

```json
"features": {
  "ghcr.io/devcontainers/features/node:1": {},
  "ghcr.io/anthropics/devcontainer-features/claude-code:1.0": {}
}
```

This time the container comes up, and she runs `claude` in its terminal. The browser signs her in and then lands on a `localhost` connection error. Back in the terminal, a login URL is printed above the paste prompt. She copies that URL into the browser, signs in there, and pastes the code the browser displays into the prompt. The same steps would have applied had no browser opened at all.